**`.DS_Store`, `Thumbs.db`, `desktop.ini`, and `__MACOSX` in a plugin folder**

These four entries are system files that validation for Anthropic's directory doesn't accept. A plugin containing any of them is blocked. Before pushing the plugin to GitHub, delete them from the plugin folder and add them to `.gitignore`:

```text
.DS_Store
Thumbs.db
desktop.ini
__MACOSX
```

Do this ahead of the first commit so that the entries never reach the repository.